Two tokens came back when the developer of a chess tournament organizer exchanged her first login code, and she isn't sure which one identifies the player. With Sign in with Claude, a Beta Service, the token endpoint `https://auth.claude.com/v1/oauth/token` returns JSON like this example:

```json
{
  "access_token": "EXAMPLE_ACCESS_TOKEN",
  "token_type": "Bearer",
  "expires_in": 3600,
  "id_token": "EXAMPLE_ID_TOKEN",
  "scope": "openid email"
}
```

The one she needs is `id_token`, a JSON Web Token that Anthropic signs and that holds facts about the user, called claims. Signing a player in doesn't need `access_token`. In Python with `httpx`, she reads the value with `response.json()["id_token"]`. It must be validated, both its signature and its `iss`, `aud`, `exp` and `nonce` claims, before she uses any claim to find or create an account.